**Where a result came from: `origin` in the TypeScript Agent SDK**

Not every result in a TypeScript Agent SDK session answers a prompt that the application sent. The `origin` field on `SDKResultMessage` records provenance. It holds an `SDKMessageOrigin`, specifically the one that Claude Code assigned to the user message that triggered the result. It is not a copy of the `origin` that the application put on its message.

Claude Code sometimes assigns nothing, and the field is then absent. That happens, for example, on a turn started by a message that has neither `origin` nor `isSynthetic`, and on results emitted before any user turn, such as startup errors.

The value `{ kind: "task-notification" }` covers several cases. The SDK can inject a synthetic follow-up turn, for instance when a background task finishes, and the result of that turn carries this kind. Cloud scheduled tasks whose trigger fired arrive with it as well, and so do server-verified messages from your other sessions. Each of those last two also has a `subkind`.

Before routing or suppressing a result, an application should check `kind` to separate answers to its own prompt from injected follow-ups. The check has a limit: an application that declares scheduled runs receives their results with `kind: "task-notification"` too, so suppressing on `kind` alone would hide them.

Origin also defines a second field on the result. `queued_turn_count` counts the messages that the application sent with `origin: { kind: "human" }` and that were still waiting at the moment Claude Code produced the result.